**Q: The Bedrock Edition of Anthropic's Prompt Engineering Interactive Tutorial is designed as a pick-and-choose reference, right? I was going to open whichever chapter looked useful.**

No, Anthropic intends the course to be worked through in chapter order. The Bedrock Edition, in the anthropics/courses GitHub repository, consists of 9 chapters, and each chapter has a lesson and a set of exercises. An appendix of even more advanced methods follows them. The README tells you to begin with `01_Basic Prompt Structure`. From there the table of contents moves through three levels: Beginner covers Chapters 1 to 3, Intermediate covers Chapters 4 to 7, and Advanced starts at Chapter 8.